The office manager of a twelve-person architecture studio has been asked to set everyone up with an AI assistant that can complete tasks and connect to the Slack workspace the studio already uses. She also wants to add and remove seats herself.

Anthropic's Team plan covers this. Claude Cowork, where users hand Claude multi-step tasks, and the Slack plugin are both included in the plan's standard and premium seats. Team is listed at $20 per seat per month and is meant for teams of 2 to 150, so twelve people fall within the range. It comes with self-serve seat management and extra usage at API rates.

When she budgets, she should remember that usage limits apply, that the price leaves out applicable tax, and that Anthropic can change prices and plans at its discretion.